**My recollection is that the initiating-coverage skill sorts risks into four buckets and puts the most under company-specific. Have I got that right?**

Yes. In Task 1 (Company Research) of the initiating-coverage skill in Anthropic's financial-services repository, the Risk Assessment section uses four categories, and every risk comes with a description. Company-specific risks get the largest count, 4-6. Industry/market risks get 3-4, while financial risks and macroeconomic risks get 2-3 each. The template shows them in this order:

```
Company-Specific Risks:
[4-6 risks with descriptions]

Industry/Market Risks:
[3-4 risks with descriptions]

Financial Risks:
[2-3 risks with descriptions]

Macroeconomic Risks:
[2-3 risks with descriptions]
```